**Is my usual `helm upgrade` enough once the stored domain is removed, or does it need extra flags?**

It needs `--set setup.force=true`, placed after `-f values.yaml`. For a Claude Enterprise MCP tunnel with a setup-issued server certificate, prepare this command in advance with your recorded chart version and digest, and run it immediately after removing the stored domain:

```bash
helm upgrade mcp-tunnel \
  oci://us-docker.pkg.dev/anthropic-public-registry/charts/tunnel:<chart-version>@<chart-digest> \
  -n mcp-tunnel \
  -f values.yaml \
  --set setup.force=true &&
  kubectl -n mcp-tunnel rollout status deployment/mcp-tunnel &&
  kubectl -n mcp-tunnel get pods -l app.kubernetes.io/component=gateway
```

Replace `mcp-tunnel` with your install name if you chose another. Argo CD works differently: start a full sync with no `setup.force`. New pods can't start until setup passes, and you still restart the pods afterward. Research preview tunnels need release 3.0.0 or later.